Retiring the old containers of a Claude Enterprise MCP tunnel waits until the second Compose project on the Docker Compose host has passed testing with no failed tool call. The old tunnel client is stopped before anything is removed; a stopping client refuses new requests and allows open calls up to 60 seconds. In step 5 of the no-gap change, with `OLD` naming the first project, that sequence opens the final command:

```bash
docker compose -p "${OLD:?}" stop tunnel-client && docker compose -p "${OLD:?}" down
```